**Did the agents in Anthropic's Opus-plus-Haiku coding test use the standard Managed Agents tools, or something custom?**

Custom ones. Every agent had two custom tools in place of the platform's built-in tools: a shell and a file editor, both run in each attempt's own sandbox, with their calls passing through an extra check as part of the evaluation's safety setup. The measurement ran October 21 to 23, 2026, on Claude Managed Agents with its own multiagent orchestration, the `multiagent_20261001` type. Claude Opus 5.5 at `medium` effort was the orchestrator, the agent that delegates work. Its subagents were Claude Haiku 5.5 at `medium`, from one predefined agent. Inline agents and dynamic workflows were turned off, so the results do not cover setups that use them.